**What should I look up before detaching a Claude Tag Bundle?**

*First time doing this. All I have is the Bundle's name.*

Gather two IDs and check one list. A Bundle is a named set of access for Claude, and each place it's attached in Slack is a Bundle target. The detach request in the Claude Tag API (beta, Claude Enterprise organizations only) needs:

- the Bundle's ID, which starts with `capp_` and appears when you list your organization's Bundles
- the Bundle target's ID, which starts with `btgt_`

Look up where the Bundle is attached to get the `btgt_` ID. The same lookup shows any other attachments. Those matter because a detach removes only one, and Claude keeps the Bundle's access through the rest, such as an attachment on the channel's workspace.